**Polling loop quits too early.** I break as soon as `result` isn't `pending`. Claude Managed Agents, Python. What am I missing?

Two more in-progress values. When you poll a Managed Agents (beta) session, `outcome_evaluations[].result` shows `pending`, `running` or `evaluating` until the grader completes its evaluation of the work against your rubric. A loop that checks only for `pending` treats `running` and `evaluating` as verdicts, though neither is one. Test against all three, as below, where `client` is an `Anthropic()` instance and `session` is your existing session:

```python
IN_PROGRESS = {"pending", "running", "evaluating"}

session = client.beta.sessions.retrieve(session.id)
waiting = any(o.result in IN_PROGRESS for o in session.outcome_evaluations)
```

Keep polling while `waiting` is true. A completed evaluation reports a value such as `satisfied`.